Timing results mean little if the feature under test never took effect. For Claude API conversations, the byte size of the second request answers that question: it reveals whether the call carried only new messages or the whole history again. Read those bytes first to confirm that the API accepted `thread`, the field for message threads, and only then begin timing.